Treating every result of an `updated_at_gte` request as new would put duplicates into your copy of Claude Academy enrollments, because this Admin API filter for recently changed course records may also return ones that are unchanged. A sync job at a Claude Enterprise organization without HIPAA readiness enabled needs a stable value for recognizing a record it has seen. One field stays constant when an enrollment changes, and it is the one to match on: `id`, for example `acen_01HXYZABCDEFGH`.